SSH connections from Claude Desktop fail on a Windows device when two conditions meet: `sshTransport` is `system-openssh`, and the Enterprise Admin Console points the device at a client that isn't Microsoft's OpenSSH. On Windows, a client named by the console is used for the connection only when it is Microsoft's OpenSSH. The console key to check in this case is `sshClientPath`.